**Checklist before restricting a CMEK key to some workspaces**

Three things need settling before an AWS KMS customer-managed encryption key (CMEK) is restricted to chosen Claude workspaces. Have the Anthropic organization ID ready. Gather a compartment ID for every workspace that uses the key, since an unlisted workspace can't use it. Check whether the key protects data already, because such a key takes one more policy statement. With those in hand, replace the policy's existing `AllowAnthropicCMEKCrypto` statement with the version carrying the compartment condition.